The **Access** picker appears in each row under **Assign access** on a Claude Tag connector's page, where a row represents a place in Slack. It lists the connector's own credentials first. After them comes each bundle on the **Bundles** tab that holds one of the connector's credentials; a bundle can hold other access too, such as other connectors. Selecting a bundle in the picker attaches that bundle at the place, along with everything else the bundle holds.